# Worked Example: Routing "Python functions" Through Claude

A video script generator uses a routing workflow, in which a router categorizes each request and sends it on to a specialized pipeline. Claude serves as the router here, as it usually does in this pattern. A user enters the topic "Python functions", and the server handles it with two separate calls to Claude.

## Call 1: classify the topic

The server sends a user message asking Claude to categorize the video topic "Python functions". In this example the assistant message comes back as:

```
Educational
```

No script exists yet. The only purpose of this call is to determine the content type.

## Between the calls: choose the pipeline

The application keeps a pipeline for each category, and every pipeline has its own workflow, prompts or tools. The input goes to exactly one of them. Because the label is "Educational", the server selects the educational prompt:

```
Develop a clear, engaging script about [TOPIC] that transforms complex information into digestible insights using relatable examples and thought-provoking questions.
```

`[TOPIC]` is a placeholder for whatever the user typed.

## Call 2: generate the script

With the placeholder filled in, the server sends Claude this request:

```
Develop a clear, engaging script about Python functions that transforms complex information into digestible insights using relatable examples and thought-provoking questions.
```

Claude's reply to this second call is the video script itself. The pipelines for the other categories, such as Comedy or Reviews, play no part in handling this topic.